**SEP-2149: Interest Group retirement and archiving in MCP**

SEP-2149 (Final, created 2025-01-15), the Model Context Protocol (MCP) proposal on group governance, allows Core Maintainers or Lead Maintainers to retire an Interest Group that is no longer active or no longer needed. It also sets the cleanup that follows any retirement, whether the group is a Working Group or an Interest Group: the group's documentation is archived and its channels are marked inactive. As with any Final SEP, the text shows the design as accepted and omits later changes.